`slack_read_user_profile` is the first tool that the Slack plugin's `standup` command tells Claude to call. The command, kept in the anthropics/knowledge-work-plugins repository, specifies that the call be made with no `user_id`. Called that way, the tool gets the profile information of the current user, including their user ID and display name. The instruction reads:

```
Use `slack_read_user_profile` (with no user_id) to get the current user's profile information, including their user ID and display name.
```